**FAQ for developers wiring screenshots into Claude browser and desktop agents**

**Why was my screenshot refused?**
With `browser_toolset_20260801` or `computer_toolset_20260801` on the Claude API, a screenshot returned as a `tool_result` that exceeds the model's image limits is rejected, not resized. Earlier computer tool versions downscale it as they would any image. Under both, shrink the screenshot before returning it and scale Claude's coordinates back to your screen.

**Can I just scale the long side to the limit?**
Usually not. The cap on visual tokens, `ceil(width / 28) * ceil(height / 28)`, decides the size for most screenshots. On the standard tier (models other than Claude 4.7 and later; 1568 px, 1568 tokens), 1920x1080 has to become 1456x819. The edge-scaled 1568x882 is wrong, so compute the size.

**How do I turn a returned point into a screen position?**
Clamp x to the resized width and y to the resized height. Then apply `x_original = x * original_width / resized_width` and `y_original = y * original_height / resized_height`. For the sizes above, (364, 546) becomes (480, 720).

**What about ordinary image blocks outside a tool loop?**
Two routes work for an oversized image. The most reliable is to resize it to Claude's target size before sending; the coordinates then apply unchanged to that resized copy, and marking the original takes the formula above. The other is to send the original and rescale whatever comes back.

**Would asking for 0 to 1000 values make clicks resolution-independent?**
Claude does poorly with normalized coordinates like these. Request absolute pixels in the prompt and do any normalizing in application code.